**We keep our Gemfile lean and nobody here wants `sorbet-runtime` in production. Will adding the Anthropic Ruby SDK drag it in?**

It won't. The `anthropic` gem has no dependency on `sorbet-runtime`. It still ships comprehensive RBI definitions, the interface files that the Sorbet type checker reads, so teams that use Sorbet get types for the library.

One consequence shows up in enums. `T::Enum` instances aren't available without `sorbet-runtime`, so the SDK can't provide them. Its enums are "tagged symbols" instead, and these are always primitives at runtime:

```ruby
# :auto
puts(Anthropic::MessageCreateParams::ServiceTier::AUTO)
```

Write your code to expect an ordinary symbol from these constants, not an enum object.